**What fields are in the raw data of TRES Finance's Ledger Reconciliation report?**

The raw_data of Ledger Reconciliation (`RECONCILIATION_LEDGER`) holds 57 columns, according to the report catalog of the tres-report-advisor skill in the TRES Finance plugin for Claude Code. Identifying columns include Balance ID, Wallet Name/Address, Asset Name/Symbol and Platform. Balances appear as three open/close sets: Open/Close Running Balance (T/$), Open/Close Historical Balance (T/$) and Open/Close Reversed Balance (T/$). Movement and results are covered by Inflow/Outflow/Fees (T/$), Realized Gains ($), Unrealized Gains ($) and Slippage (T/$). The catalog's list of key columns ends with the Check columns, Has Price? and Unit Prices.